A `cancel` response, or silence where a follow-up call was expected, can mean that the person in a Claude chat conversation took too long and Claude withdrew the form or link. A remote MCP server on specification 2026-07-28 needs to handle both outcomes. The figure to design around is 90 seconds, although some conversations allow up to a little under four minutes. This is the chat time-to-answer limit of MCP elicitation, the feature that lets a server ask the person for input mid tool call.